Nobody can state the cost per task of moving a Claude API workload to a bigger model or raising its effort level until that setup has actually run. Both moves are classed as paid levers, yet a price needs a measurement first. A measured latency search resolves this inside its sweep of model, effort and thinking: the candidate is judged by the cost observed in a short initial round, the quick first pass.